Tool runner is the name of an SDK abstraction for tool use on the Claude API. It takes care of three things automatically. The first is the agentic loop, the cycle in which Claude requests tools through `tool_use` blocks and the application returns `tool_result` blocks. The other two are error wrapping and type safety.